Claude Code v2.1.293 and v2.1.328 are two minimum versions that matter on Microsoft Foundry, Amazon Bedrock, and Google Cloud (Google managed). The lower one applies when the model is Haiku 5.5, and the higher one applies when the model is Sonnet 4.6 or Opus 4.6. They are the minimums for a capability that all seven Claude Code providers offer, namely auto mode.